**How long does a Claude Managed Agents transcript stick around? I'm collecting sessions to feed a dream next month and don't want them expiring first.**

They stay stored until you delete them. Sessions are stateful resources, so their transcripts persist, and a dream (the research preview job that mines past sessions to rebuild a memory store) never deletes or modifies its inputs. Time your cleanup with care: deleting an input session while the dream is `pending` or `running` makes it fail with `input_session_unavailable`.

On data handling, dreams are not eligible for zero data retention (ZDR) on `/v1/agents`, `/v1/sessions` and `/v1/environments`. Self-hosted Managed Agents under Legacy ZDR is the only exception to that.